A freight dispatcher's in-house developer, Tomasz, keeps function descriptions for Claude in one Go file and the code that runs them in another, joined by a lookup table that drifts out of date.

In the Anthropic Go SDK, the `toolrunner` package removes that split by producing a `BetaTool`, a value that combines a tool's definition with its execution handler. Three constructors build one, and they differ in where the input schema comes from:

- `NewBetaToolFromJSONSchema` generates it from a struct with `jsonschema` tags, and is the recommended choice.
- `NewBetaToolFromBytes` takes JSON schema bytes.
- `NewBetaTool` takes an explicit `BetaToolInputSchemaParam`.

The constructors are generic, but Tomasz doesn't have to write out the type parameter. It is inferred from the handler function's signature, so a handler accepting `input GetWeatherInput` is enough to settle it.